**What `validate_asm.py` checks**

The `validate_asm.py` validator belongs to the instrument-data-to-allotrope skill in the bio-research plugin (anthropics/knowledge-work-plugins) and inspects Allotrope Simple Model (ASM) output. The skill's Field Classification Guide lists five things it checks for:

- Fields that are incorrectly flattened on measurements, meaning placed directly on the measurement when they should be nested.
- A missing `sample document` wrapper.
- A missing `device control aggregate document` wrapper.
- A missing `custom information document` for vendor fields.
- Liquid handler data with separate transfer types instead of paired records.